A technical writer drafts long, many-line prompts for Claude Code. Partway down one of them he decides that a paragraph needs real rework and would be easier to fix in his own text editor. He doesn't want to hunt for his place once the editor opens.

Ctrl+G opens the external editor in Claude Code, and version 2.1.286 improved where it lands. Editors that take a line number now open on the line the cursor is on in the prompt. He leaves the cursor on the line he wants to fix, presses Ctrl+G, and the editor starts on that same line.

The improvement has one condition: the editor must be one that takes a line number. The 2.1.286 change applies to those editors only, so whether he gets it depends on which editor he uses.